A history teacher on a Pro plan wants Claude to gather dates from a museum's online collection. He spends a few minutes hunting for a switch that lets Claude open websites, assuming he has to enable something first.

He doesn't have to. Claude Cowork has a built-in browser in the Claude desktop app, announced by Anthropic on August 26, 2026. Once it reaches a user on a Pro, Max, Ultra, or Team plan, it is on by default. Giving Claude a task that involves a website makes the browser open on its own.

So the teacher's only step is to describe the museum task in Cowork. The condition is that the rollout has reached his account. One exception applies: for people who already use the Claude in Chrome extension, that extension stays the default browser for Cowork.